# True or false? Five claims about self-hosted Claude Managed Agents on Kubernetes

In this deployment, servers run in the namespace `cma-server`, and each session's tools run in a sandbox pod whose network reach is set by `egress.mode` in `cma-values.yaml`.

**"Sandboxes in `gateway` mode need `api.anthropic.com` on the host list."** False. `gateway` mode lets sandboxes reach only listed hosts, besides your servers and the dispatcher, and these sandboxes don't need that one. Listing it gives code with its own Developer API key a way to send data out. List only the hosts that commands need, since any host that accepts uploads, such as a Git host, can receive data.

**"MCP servers keep working in `closed` mode."** True. Your server connects to MCP servers and makes the model calls, and `egress.mode` restricts only the sandbox's own traffic. An agent can therefore still send data through those paths in every mode.

**"A registry outage doesn't affect new sandboxes."** False by default: sandboxes can't start while the registry is down. Setting `image.pullPolicy` to `IfNotPresent` uses images already on the nodes, at the cost of never reusing a tag, because nodes would keep running the old image.

**"A load balancer aimed at the pods needs its own readiness probe."** True. The `cma-server` Service sends traffic only to ready servers. A load balancer that bypasses it must probe `/cma-server/readyz` on each pod and skip one that returns `503`.

**"If the port forward fails, it is safe to try the address anyway."** False.

```bash
kubectl -n cma-server port-forward --address 127.0.0.1 svc/cma-server 8400:8400
```

This command fails when another program holds the port, and that program could read the keys you send there. Free the port, rerun the command, and connect to `127.0.0.1` rather than `localhost`.